**Q: I run marketing for a small online shop and we're spread over a lot of channels. Am I right that the Supermetrics plugin for Claude goes beyond ad networks and does more than read data?**

Yes, going by its Claude marketplace listing. The listing for Supermetrics Marketing Analytics says users can query data, analyze performance and manage ad campaigns across 200+ platforms, so campaign management sits alongside querying and analysis. It also names six categories of coverage: advertising, analytics, social media, CRM (customer relationship management), ecommerce and email marketing. Advertising is therefore only one of the areas. The 200+ figure is the listing's own claim about the plugin's reach.